**CAPTCHAs and other human checks** is an organization setting for Claude that gives users a **Let Claude try** option when a site presents a CAPTCHA, for example in the built-in browser or Claude in Chrome. Team and Enterprise plans both have it off by default, and organizations that have enabled HIPAA can't use it at all. Users remain able to complete a check on their own while the setting is off.